An engineer at a logistics software company needs her servers and clients for the Model Context Protocol (MCP) to handle freight-specific logic. Most MCP users would never need it, so she doubts that it belongs in the base protocol.

Her idea fits the definition of an MCP extension. SEP-2133, created on 2025-01-21 and kept as a historical record of the accepted design, defines an extension as an optional addition to the specification that defines capabilities beyond the core protocol. The functionality may be:

- modular, meaning a distinct feature such as authentication
- specialized, such as industry-specific logic
- experimental, such as a feature being incubated for potential inclusion in the core

Freight logic is the specialized kind, so she can describe it as an extension that other implementations are not forced to adopt. The current MCP specification gives the authoritative requirements.